An open-source maintainer lists her plugin in a community marketplace for Claude Code and hears from hobbyists who have never registered with any code host. She considers building zip files just for them, although the code already lives in a public repository.

Zips are unnecessary here. Claude Code clones a public `url` or `git-subdir` plugin source over HTTPS without credentials, provided the marketplace entry gives an `https://` URL. Such an entry installs for people with no git-host account.

How she writes the entry matters. A `github` source, or a `git-subdir` source written as `owner/repo`, is handled differently, and users without a GitHub SSH key then have to set `CLAUDE_CODE_PLUGIN_PREFER_HTTPS=1`. A full `https://` URL for the public repository avoids that extra instruction.